**For years my rule has been: to spot a failed plugin update, read the plugin's scan result through the Plugins API. Still valid?**

That logic needs updating. A Claude Platform change dated January 7, 2027 lets Git-synced updates to member-owned plugins wait for their content scan, and the member keeps their current version in the meantime. Anthropic named two kinds of Plugins API code to update as a result: code that looks for failed updates in the plugin's scan result, which is your case, and code that treats the newest version as the one being served.

The rollout reaches organizations gradually, so your check may not have been affected yet. Anthropic's guide section "Versions and the served version" covers the new behavior.